Dana owns a small design studio whose staff buy fonts and printer ink on company cards. Those purchases show up in her expense tool alongside everything else, and she worries that one will be paid a second time when this week's supplier payments go out.

The ap-processor skill in Anthropic's Small Business plugin addresses this directly. An item from a Ramp or Expensify feed is a card charge that carries a merchant and an amount. The skill does not count it as a bill, because the money has already been paid. Its instruction to Claude is firm: "Never stage it into a payment run." A payment run is the batch of bills lined up to be paid.

When Dana's ink purchase arrives through her Ramp feed, it stays out of the batch of bills awaiting payment.